No code has to change because of the relicensing that arrives with Claude API version `2026-10-21`. The only task is a record-keeping one: update the entry for the Claude SDK or the `ant` CLI if you keep track of what your dependencies are licensed under. Older releases stay MIT-licensed. Beginning with the first release of each that uses `2026-10-21`, the entry should read Apache License, Version 2.0.